Historical Financial Analysis is a section of 1,200-1,800 words in the equity research report specified by Task 5 (Report Assembly) of the initiating-coverage skill, part of Anthropic's anthropics/financial-services repository. Five topics fall within it: revenue trends and drivers, margin evolution, cash flow analysis, the trajectory of key metrics, and historical context.